"Unable to fetch alerts for CA." is the text that the `get_alerts` tool of the example Rust Model Context Protocol (MCP) weather server returns when the upstream National Weather Service request for that state fails. Although the method's return type is `Result<CallToolResult, ErrorData>`, this failure travels in the `Ok` variant and not as an `Err(ErrorData)`. What marks it as a tool error is the `rmcp` constructor `CallToolResult::error`:

```rust
Ok(CallToolResult::error(vec![ContentBlock::text(format!(
    "Unable to fetch alerts for {state}."
))]))
```